Priya writes scripts in Lua for a small game studio and works with Claude Code in her terminal. She wants something in that setup that understands her code and reports problems in it.

The plugin that fits is lua-lsp, a Lua language server plugin for Claude Code. It provides two things: code intelligence and diagnostics. It lives in Anthropic's GitHub repository anthropics/claude-plugins-official, in the folder `plugins/lua-lsp`. That repository uses its `/plugins` directory for internal plugins that Anthropic develops and maintains, and it also holds the `claude-plugins-official` marketplace for Claude Code.

The repository's README adds a warning that applies before Priya installs anything: users should make sure they trust a plugin before installing, updating, or using it. Anthropic does not control what MCP servers, files, or other software are included in plugins and cannot verify that they will work as intended.